A developer advocate wants to publish her company's internal command-line tool under the short, permissive terms that many projects use. One module was copied in from a project with stricter sharing rules. The outbound check in the `/oss-review` skill, part of Anthropic's claude-for-legal ip-legal plugin, exists for code that a team is preparing to open-source.

Its first item confirms that the chosen outbound license, the one the team releases under, is compatible with the license of every embedded dependency, direct and transitive. The skill's example fits her case: code that embeds GPL code cannot be released under MIT, because the combined work must be GPL. If her copied module is GPL, her MIT plan fails the check. The result appears in the memo's outbound check section, and strong copyleft findings go to an attorney before the code is released.